**I'm staring at a deck's XML trying to work out how the logo is defined. What does a picture look like in there?**

A slide image is a `<p:pic>` element. This is the logo example from the pitch-deck skill's XML reference (Pitch Agent plugin, anthropics/financial-services):

```xml
<p:pic>
  <p:nvPicPr>
    <p:cNvPr id="99" name="Company Logo"/>
    <p:cNvPicPr>
      <a:picLocks noChangeAspect="1"/>
    </p:cNvPicPr>
    <p:nvPr/>
  </p:nvPicPr>
  <p:blipFill>
    <a:blip r:embed="rIdLogo"/>
    <a:stretch>
      <a:fillRect/>
    </a:stretch>
  </p:blipFill>
  <p:spPr>
    <a:xfrm>
      <a:off x="10800000" y="200000"/>
      <a:ext cx="800000" cy="600000"/>
    </a:xfrm>
    <a:prstGeom prst="rect">
      <a:avLst/>
    </a:prstGeom>
  </p:spPr>
</p:pic>
```

`r:embed` points to a relationship ID. `<a:xfrm>` sets position and size in EMUs, and x=10800000, y=200000 puts this logo at the top right. For inserting new images, the skill directs you to python-pptx.